A single interface button changed how an Anthropic security lead saw her own abilities. The button was for CLUE (Claude Looks Up Evidence), the detection and response platform her team was building, and Claude Code added it right away, with a better result than she would have produced herself. Afterward she realized she was "not bound by my own technical limitations anymore." That account comes from Jackie Bow of Anthropic's Detection Platform Engineering team.